**Stagehand plugin for Claude Code**

Stagehand is a plugin listed in the Claude marketplace on claude.com. It adds browser automation to Claude Code, so a user can control a web browser by writing requests in natural language. Its listing names three main uses: automating web tasks, extracting data, and navigating websites. The user describes the web task in ordinary words during the conversation with Claude, and the plugin supplies the browser control that carries it out.